**Q: I heard Claude Marketplace got bigger recently. What changed, and how many partner offerings does it have now?**

On November 4, 2026, Anthropic announced in the Claude changelog that Claude Marketplace had added new partner agents and products in four areas: security, developer infrastructure, creative, and productivity work. With those additions, the Marketplace had over 25 partner agents and products as of that date. Claude Marketplace is the place where teams find partner tools and services to get more from Claude. The changelog entry was titled "Claude Marketplace adds agents and products for security, creative, and productivity work," and it named new listings such as Chainguard, Datadog, Runway, and Asana.